**The page for a latency feature won't load. Can I fill in the price from memory for my proposal?**

*I've worked with the Claude API for a long time and I'm fairly sure of the numbers.*

Leave remembered figures out. A Claude API latency lever's availability, parameters, limits and price should come from its current live documentation page, and any dollar figure from the current pricing page. When a page fails to load, say so in the proposal. If you fall back on a stored reference copy designated for those facts, label them "cached, not verified". Otherwise give no figures and size the change only relatively, as largest, medium or small.